# Questions and Answers: Plugins, Skills, and MCP Apps on Disk in Claude Desktop on 3P

These answers apply to Claude Desktop on third-party (3P). Each path is relative to the app's application-data directory, such as `%LOCALAPPDATA%\Claude-3p\` on Windows.

**Why is there no `cowork_plugins/` folder on this device?**
The app creates `local-agent-mode-sessions/.../cowork_plugins/` at the first plugin install. Once it exists, it holds both the plugins that the user installed and those that the organization provisioned.

**Are older plugin versions kept?**
In Claude Desktop 20.10192.0 or later, yes, for plugins that the user uploaded. The folder keeps up to 20 earlier versions of each one.

**Where do a user's own skills go?**
Skills that the user created or uploaded are in `local-agent-mode-sessions/skills-plugin/`. Version 20.10192.0 or later adds as many as 20 earlier versions per skill to that folder, and those versions can still contain content that the user has removed since.

**Where is a sign-in to a plugin server stored?**
On Windows and Linux, the user's sign-ins to plugin servers are in a `.credentials.json` file, found under `plugin-mcp-auth/` and `connectors/*/plugin-mcp/`. This location covers sign-ins made outside **Code**.

**Where does a connector's MCP App save its data?**
That data can be in `IndexedDB/` and `Local Storage/`.

**Does that data go away with the conversation?**
In part. When Claude Desktop 20.10192.0 or later deletes a conversation, it deletes the data that an MCP App saved for that one conversation. Anything the MCP App shares between conversations can remain on the device.